**Q: Getting `too_many_connector_requests` from the Claude platform's beta Connector Requests API. Rate limit? Back off and retry?**

No, retrying will not help. The error `too_many_connector_requests` means that there are more connector requests than the endpoint can read in one call. It concerns the number of connector requests the endpoint has to read, and it arrives with HTTP status 400. Its details have the type `BetaTooManyConnectorRequestsErrorDetails`, which carries:

```
error_code: "too_many_connector_requests"
```

Read the error message instead of repeating the call. The message says which filter, if any, narrows the call. The words "if any" matter, because a narrowing filter is not guaranteed to exist.